Product counsel at a marketplace company remembers a due date from a data request she handled two years ago and asks whether she can reuse it for a new one.

The dsar-response skill in Anthropic's claude-for-legal privacy-legal plugin tells Claude to research the currently operative response deadline for a Data Subject Access Request, for the specific right invoked and the applicable jurisdictions. The research also checks whether an extension mechanism exists, how much time it adds, and what notice the data subject must receive. It identifies when the clock starts: the default is receipt, verified per regime. The controlling statute or regulation is cited with pinpoint references.

Effective dates are noted as well. The skill's reason is that data protection response timelines are amended frequently and new state laws introduce their own clocks, so her remembered date needs checking.